An appliance maker translates repair manuals in bulk and has an alarm that fires when a job consumes unusually many tokens. The alarm went off the day the pipeline moved from Claude Haiku 4.5 to Claude Haiku 5.5, though the manuals were the usual length.

The tokenizer, which splits text into tokens, explains it. Claude Haiku 5.5 uses the same tokenizer as Claude 4.7 and later models, and the same input text produces approximately 30 percent more tokens than on Claude Haiku 4.5. The exact increase depends on the content. Messages API requests, responses, and streaming events keep the same shape; what shifts is anything measured or budgeted in tokens. `usage` fields and token counting results are higher for identical text, and a given number of tokens holds less text.

To reset the alarm, count representative manuals with `model` set to `claude-haiku-5-5`.